**Q: Before speeding up our Claude application, what should the team agree on?**

Four choices bound the work, and `/claude-api latency-optimize` normally asks about them once:

1. **Cost per task:** no extra cost, up to double today's cost, or no limit.
2. **Quality:** no drop, or a drop allowed. Without an eval this question is skipped, since quality can't be checked.
3. **Metric:** time to last token (TTLT, until the full task finishes) or time to first output (TTFT, until the first text or tool call appears, after any thinking).
4. **Requests:** p50 (typical), p90 (slowest 1 in 10) or p99 (slowest 1 in 100).

Questions that your request already answers, or that the code settles beyond doubt, are left out. Only you can relax a limit.